**Monolith and microservices compared: the playbook's trading system**

Anthropic's Code Modernization Playbook says development teams use agentic coding solutions to split monolithic applications into microservices, which can be developed, deployed and scaled independently. It adds that the existing code must be analyzed carefully to find service boundaries, shared data dependencies and transaction boundaries. Its illustrative Java trading code shows both sides of such a split.

| | Monolith | Microservices |
|---|---|---|
| Entry point | One `@Transactional` method, `executeTrade` | `createOrder` in `OrderService`, a REST controller, with `@CircuitBreaker` |
| Scope | Validation, risk calculation, order insertion and settlement together | `OrderService` handles only order management |
| Risk | A VaR (value at risk) check against the account limit, inside the order flow | A separate `RiskService` with its own data store |
| Communication | Synchronous settlement, which causes bottlenecks | Asynchronous events |

In the monolith, settlement happens inside the trade call:

```java
    // Synchronous settlement causing bottlenecks
    Settlement settlement = settlementProcessor.process(order);
```

After decomposition, `OrderService` builds the order with the status `PENDING_RISK_CHECK`, saves it, publishes an event and returns an accepted response:

```java
    order = orderRepository.save(order);

    // Asynchronous event-driven communication
    eventPublisher.publish(new OrderCreatedEvent(order));

    return ResponseEntity.accepted().body(OrderResponse.from(order));
```

`RiskService` handles that event in a method marked `@EventListener` and `@Async`. Depending on its assessment, it publishes either a `RiskApprovedEvent` or a `RiskRejectedEvent`.

The sample scenario that accompanies the code credits the decomposition with three results: services could be deployed independently, they scaled automatically based on load patterns, and faults were isolated, so that settlement failures don't impact order placement.